**Keeping uneven images centered in an MCP app widget**

Images with very different aspect ratios can be made to sit centered in an MCP app widget with two steps, in order. First, on the server, each image is rewritten to a predictable variant such as a square-bounded one; this happens before the fetch that produces the inline data URL. Second, the widget's image container is styled with a fixed `aspect-ratio` plus `object-fit: contain`. Anthropic's build-mcp-app skill gives this advice as "Normalize image shapes server-side", for cases where the shapes vary wildly.